**`--bg` placed before a `--teleport`, `-w` or `--resume` value**

`claude --teleport --bg <session>`, `claude -w --bg <name>` and `claude --resume --bg <id>` were changed in Claude Code 2.1.359, released January 5, 2027. In some cases where no prompt is typed, they began to exit with an error. The correction is to move the value ahead of `--bg`, as in:

```
claude -w <name> --bg
```